# Spelling Sheet: Client Names for Claude Platform on AWS in Four SDKs

Developers who switch languages often carry a class name from one SDK into another. The clients for Claude Platform on AWS are named differently in each, down to the capitalization of "AWS".

| SDK | Install | Construct |
|---|---|---|
| Ruby | `gem install anthropic aws-sdk-core` | `Anthropic::AWSClient.new` |
| C# | `dotnet add package Anthropic.Aws` | `new AnthropicAwsClient()` |
| TypeScript | `npm install @anthropic-ai/aws-sdk` | `new AnthropicAws()` |
| PHP | `composer require anthropic-ai/sdk aws/aws-sdk-php` | `new Anthropic\Aws\Client()` |

**Ruby capitalizes all three letters.** The class is `AWSClient`. Writing `AwsClient`, as the C# name might suggest, raises a `NameError`.

**TypeScript has no `Client` suffix.** The name is brought in with `import AnthropicAws from "@anthropic-ai/aws-sdk"`.

**PHP puts `Aws` in the namespace.** The class itself is simply `Client`. Rust follows a similar idea with a lowercase module path: after `cargo add anthropic --features aws`, the call is `anthropic::platforms::aws::Client::from_env()?`.

**Argument names differ too.** The no-argument forms in the table depend on `AWS_REGION` and `ANTHROPIC_AWS_WORKSPACE_ID` being in the environment. To pass the region and workspace ID explicitly, Ruby uses snake case:

```ruby
Anthropic::AWSClient.new(aws_region: "...", workspace_id: "...")
```

PHP uses camel case for the same two values:

```php
new Anthropic\Aws\Client(awsRegion: '...', workspaceId: '...')
```